**Can I reuse `tool_use_id` when returning a custom tool's output in Managed Agents?**

*That's the field my confirmation code fills in, so I copied it over.*

The value carries over, but the parameter name changes. In Claude Managed Agents (beta), `user.tool_confirmation` takes `tool_use_id`, while `user.custom_tool_result` takes `custom_tool_use_id` (Java: `customToolUseId`; PHP: `customToolUseID`; C# and Go: `CustomToolUseID`). Both hold the event ID of the tool call.

Custom tools execute in your own system. Take the name and input from the `agent.custom_tool_use` event, and if the call is allowed, run the tool and return its output. In Python, with `call_tool` as your own function:

```python
client.beta.sessions.events.send(
    session.id,
    events=[
        {
            "type": "user.custom_tool_result",
            "custom_tool_use_id": event.id,
            "content": [
                {"type": "text", "text": call_tool(event.name, event.input)}
            ],
        },
    ],
)
```